**I'm new here: why did my file download turn into a 404?**

*Hi all! My script downloads a generated file from the Claude API using its ID. Now it gets a 404 and the body mentions `file_expired`. I triple-checked the ID for typos. What's going on?*

The file has expired. A file's `expires_at` value marks when its content stops being available. Once that time has passed, the Download File endpoint (`GET /v1/files/{file_id}/content`) responds with HTTP status 404, and `error.details.error_code` in the response body is `file_expired`.

That code means the content is no longer available, so a typo isn't the explanation. If your script needs the content, have it make the download before `expires_at` passes, and check for `file_expired` so it can report this case clearly.